**Q: I already run /verify after /simplify by hand in Claude Code, pretty much every time. What would chaining them change?**

Delba de Oliveira, a member of the Claude Code team, describes the change as a habit turning into a contract. In her July 22, 2026 article on verification loops, the habit is "I always run /verify after /simplify" and the contract is "/simplify always runs /verify when it finishes". Chaining means that one skill calls another at its end, so the second step is written down in a skill and no longer waits on you to type it. In that pairing, `/simplify` cleans up the diff and `/verify` confirms end-to-end behavior. The trade, she notes, is flexibility for automation.